Accept in each organization, or accept once? That is the decision when you offer your customers zero data retention (ZDR) on Claude from multiple organizations that are still unconnected in the Verification Portal. Separate organizations each need their own acceptance of the terms. A single acceptance requires joining them first, after checking whether there are reasons to wait. Weigh this carefully, because you can't reverse the join yourself. The joining step is linking your organizations, at https://portal.anthropic.com/linked-accounts.